**Document quality guidelines for PDF support**

The quality guidelines for PDFs sent to the Claude API apply across all active models, `claude-opus-5-6` included. Use standard fonts, make sure the text is clear and legible, and rotate pages to their proper upright orientation. Split large PDFs into chunks when needed. Splitting can matter before the page limit (600 per request, or 100 when the request's context window is under 1M tokens), since dense documents can fill the context window first.